**Our Claude agent sends a big prompt plus the whole conversation on every call. Can I do anything on the input side to speed it up?**

Yes. Anthropic's "Latency Optimization on the Claude API" cookbook calls this lever input token management, and it has four parts.

Start by sending fewer tokens on each call. Next, use prompt caching so the API stops reprocessing the same prefix, meaning the repeated opening portion of your prompt. You can also pre-warm the cache. Finally, use message threads to avoid resending the conversation.

For your setup, prompt caching targets the large repeated prompt, and message threads target the conversation history. Test each change on an eval that tracks both latency and accuracy, as the cookbook does.